**Okay, so I'm going with VoyageAI for the embeddings in my Claude project. I already have an Anthropic account and key, so am I basically set up?**

Not yet, because VoyageAI has its own account and its own key. There are three things to do before you can generate text embeddings, the lists of numbers that represent the meaning of text:

1. Sign up for a separate VoyageAI account.
2. Get a VoyageAI API key, which is free to get started.
3. Add that key to your environment variables, under the name `VOYAGE_API_KEY`.

The extra setup exists because Anthropic doesn't currently provide embedding generation. VoyageAI is the provider recommended by the Claude Academy course "Building with the Claude API".